# Three mistaken beliefs about cost in a Claude eval

Each belief below leads to a wrong spend figure in an eval that uses the `/claude-api build-eval` report format, where per-case results are rows in `results.jsonl`.

**"The runner should write `cost_usd` itself."** It should not compute cost at all. The value is derived afterwards: the full viewer does the arithmetic when it is present on disk, and otherwise cost is worked out when results are reported, using current model prices. Cache writes are priced at 1.25× the input rate, while the cache-read price depends on the model. If a model is missing from the viewer's built-in price table, supply its rates in `.claude/hillclimb/<flow>/_state.json` as a map shaped `prices: {model_id: {in, out}}`.

**"The config already names the model, so copying it to each row is fine."** The config records what was requested, and the row needs what the API response reported. Since cost comes from the row's `model` multiplied by its `usage`, reading the value from the response means that a change of model cannot be billed at the old model's rate. It also exposes a swap that never took effect, because the rows keep showing the previous model.

**"Only the application's tokens count."** In a model-graded eval, a second model, the judge, scores each output, and its calls cost money too. The full formula is `model` × `usage` plus `judge_model` × `judge_usage` when those two judge fields are present. A row that omits them reports only the application's share, and as much as half of the true spend can go unseen.